**Q: I want MCP over a Unix domain socket. Since stdio is tied to subprocesses, I figure I need to design my own length-prefixed framing. Sound right?**

You most likely don't need a new framing, and the specification recommends against it. In revision 2026-07-28 of the Model Context Protocol (MCP), a custom transport running over a reliable bidirectional byte stream, with Unix domain sockets and TCP as the named examples, SHOULD reuse the stdio framing instead of defining another. The stdio binding is simply newline-delimited JSON-RPC over a byte stream. Its process-lifecycle rules are the only part specific to standard streams, so the framing carries over to a socket. Send newline-delimited JSON-RPC messages on your socket and leave the process-lifecycle rules aside.